**Troubleshooting: Update External Key fails on Claude Platform on AWS**

Update External Key edits an organization's CMEK (customer-managed encryption key) config. When a curl call fails on Claude Platform on AWS, work through these checks.

**Compare the command with the working form.**

```bash
curl https://aws-external-anthropic.$AWS_REGION.api.aws/v1/organizations/external_keys/$EXTERNAL_KEY_ID \
    -H 'Content-Type: application/json' \
    -H 'anthropic-version: 2026-10-21' \
    --aws-sigv4 "aws:amz:$AWS_REGION:aws-external-anthropic" \
    --user "$AWS_ACCESS_KEY_ID:$AWS_SECRET_ACCESS_KEY" \
    -H "x-amz-security-token: $AWS_SESSION_TOKEN" \
    -H "anthropic-workspace-id: $ANTHROPIC_AWS_WORKSPACE_ID" \
    -d '{}'
```

`$AWS_REGION` appears twice, once in the host and once in the `--aws-sigv4` value. The access key ID and secret go in `--user`, joined by a colon. The session token goes in `x-amz-security-token` and the workspace ID in `anthropic-workspace-id`.

**Check the path.** The last segment is `external_key_id`, the External Key's ID, a string of at most 2048 in length. The `anthropic-version` header is optional for this endpoint.

**Check `geo` if the body contains it.** This optional data residency setting takes `"us"` or null, because `us` is the only supported geo. It also cannot be changed after a workspace references the config.

**Read the error code.** The endpoint has two codes of its own, each found at `error.details.error_code` in the response body:

- `external_key_in_workspace_policy` comes with HTTP status 400.
- `sandbox_egress_restricted` comes with HTTP status 403.

The call can also return the general HTTP errors that any method of the API can return, so a failure does not always carry one of these two codes.